`compact-2026-09-04` is the beta header for background compaction, which summarizes a conversation while it continues and swaps the summary in later. The Python SDK passes it through the `betas` argument:

```python
client.beta.messages.create(
    model="claude-opus-5-6",
    max_tokens=16000,
    betas=["compact-2026-09-04"],
    messages=history,
    compaction={"type": "summarize"},
)
```

The feature has beta status on the Claude API, Amazon Bedrock, Claude Platform on AWS, Claude Models on Google Cloud (Google managed) and Microsoft Foundry. On Amazon Bedrock's `bedrock-runtime`, it is reached through the InvokeModel API, and the beta goes in the request body.